One `bash` call goes through, another is refused, and a third waits for a person, all in the same Claude Managed Agents session. That pattern appears when the server evaluates calls individually, weighing which tool is used, what input it was given and what the session contains up to that point. No toolset behaves this way unprompted: the agent toolset defaults to `always_allow` and MCP toolsets to `always_ask`. The behavior, recommended for the agent toolset, comes from explicitly choosing the `auto` permission policy.